# Reference card: headers and body of `POST /v1/deployments`

This card describes the raw HTTP request that creates a scheduled deployment in Claude Managed Agents. A scheduled deployment packages what a session needs together with a timer, so that the platform can start sessions on a recurring basis. The feature is in beta.

**URL:** `https://api.anthropic.com/v1/deployments`, with a JSON body.

| Header | Value |
|---|---|
| `x-api-key` | `$ANTHROPIC_API_KEY` |
| `anthropic-version` | `2026-10-21` |
| `anthropic-beta` | `managed-agents-2026-04-01` |
| `content-type` | `application/json` |

| Body field | Role | Example |
|---|---|---|
| `name` | The deployment's name | `"Weekly compliance scan"` |
| `agent` | Required; same shape as in `sessions.create` | `"$AGENT_ID"` |
| `environment_id` | Required; same shape as in `sessions.create` | `"$ENVIRONMENT_ID"` |
| `async_tools` | Set on new deployments | `{"type": "enabled"}` |
| `initial_events` | Events that kick off every run | A list with a `user.message` or `user.define_outcome` |
| `schedule` | When the deployment fires | `{"type": "cron", "expression": "0 20 * * 5", "timezone": "America/New_York"}` |

Some notes on the body follow. In a curl request the agent ID and the environment ID are written as quoted strings, which a shell heredoc can fill in from variables. Beyond the fields above, a deployment may bundle optional files, GitHub repositories, memory stores and vaults.

Enabling `async_tools` affects each session that a run creates: the session receives async tools, and these change how a client answers calls. The `schedule` can be as fine as one minute and no finer.